`design_metrics` reports a user's Claude Design activity in the Claude API's List User Activity response (`GET /v1/organizations/analytics/users`), which needs a Claude Enterprise plan and the `read:analytics` scope. Its fields are `distinct_projects_created_count` (projects created), `distinct_projects_used_count` (projects the user worked in), `distinct_session_count` (sessions) and `message_count` (messages sent). `distinct_projects_used_count` and `distinct_session_count` are approximate, with typical error under 2%, when the request covers a date range, and they are null on aggregated rows where a distinct count cannot be computed.